**Controlling how many tool calls run at once**

The number of tool calls served simultaneously is configurable when a Claude Managed Agents (beta) client relies on the session tool runner or `EnvironmentWorker` to serve calls. Before enabling async tools, which allow the agent to continue during tool calls, move these helpers to their latest version. The option to look at for concurrency is named `maxConcurrentCalls` in TypeScript and `MaxConcurrentCalls` in Go, and its base name is `max_concurrent_calls`.